**Q: My understanding is that CrowdStrike's Claude integration already runs through Falcon AIDR and Falcon Shield. Is that right?**

Not quite. CrowdStrike's integration with the Claude Compliance API brings Claude activity into the Falcon platform, and it delivers real-time visibility, detection, and automated response through Falcon Next-Gen SIEM (security information and event management) and CrowdStrike's Agentic SOAR (security orchestration, automation, and response). Falcon AIDR and Falcon Shield are described as a future addition: the integration will further extend protection with them to continuously detect, govern, and secure AI usage at scale. The Compliance API, which lets security platforms monitor Claude activity, is available to Claude Enterprise plans and Claude Platform customers. To connect it, use the CrowdStrike setup guide.